Sometimes a developer needs to recommend a low-risk way to speed up a Claude API application before any quality evaluation has been run. Calling the option "safe" or "free" would overstate what is known, since any change might alter the model's output on a given workload. The honest recommendation has two parts: how risky the change appears to be, and what test would settle the matter. For the first part, the wording to use is "least likely to change the answers". For the second, name the check, such as running the project's eval with the change applied.